**Streaming is only for chat interfaces, right?**

*My Python service sends Claude a prompt and writes the finished answer to a database. I figured a plain non-streaming call is the obvious fit.*

Streaming is the better default there too. With the Claude API Python SDK, open a stream and call `.get_final_message()` right away. You receive the complete response, you handle no individual events, and you gain timeout protection.

```python
with client.messages.stream(
    model="claude-opus-5-6",
    max_tokens=64000,
    messages=[{"role": "user", "content": "Analyze this problem"}]
) as stream:
    response = stream.get_final_message()
```

This matters most for long outputs. The SDK raises `ValueError` on non-streaming requests that it estimates will exceed about 10 minutes, because idle connections drop, and a large `max_tokens` can trigger that check.